Two Anthropic organizations may end up using one AWS account for Enterprise Frontier Safeguards (beta) customer-owned storage on Amazon S3, and you can keep that account. If the Claude Console's storage test objects, first verify that you deployed the dialog's file for this specific bucket, then rerun the test. The objection arises when part of the setup was used by another organization, possibly a deleted one, or when the bucket name is in use in a different AWS account. It shows up in **Test setup** as one failed check beginning "Another organization's External Storage".